**A teammate moved off our account work, so I archived the Claude project we shared. That cuts off their access, correct?**

No, archiving doesn't do that. It neither resets a Claude project's sharing permissions nor removes members. All members, their permission levels, and the project knowledge are preserved, and when you unarchive the project, everything is restored exactly as it was, including your teammate's role.

To revoke someone's access, remove them in the project's sharing settings. In the sharing menu, the project creator can click on the member's current role and select "Remove access." Project sharing is a Team and Enterprise plan feature, available unless an admin has turned it off.